At a family-run accounting office, the manager turned on **Block other accounts after a member signs in** in the Enterprise Admin Console. A week later he saw a bookkeeper chatting on claude.ai in a browser with a personal account, and an intern using a personal account in Claude Desktop on a shared computer. He wonders whether the setting failed.

It worked within its scope. The switch applies to Claude Desktop, for the computer login where someone used the app signed in to the organization. It doesn't cover sign-ins outside Claude Desktop, such as claude.ai in a browser and the mobile apps. It also doesn't cover other computer logins on the same device, and the intern had a separate login. Tenant restrictions on the network can limit `claude.ai` and `api.anthropic.com` to the office's Claude organizations.